**The name `mongodb-search-and-ai` makes me think it's just for vector stuff. Is keyword-style full-text search handled somewhere else?**

No, the same skill handles both. In the MongoDB Atlas (Managed MCP) plugin for Claude, `mongodb-search-and-ai` covers three kinds of search in MongoDB: Atlas Search, which is full-text; Vector Search, which is semantic; and Hybrid Search. Its description says that it covers everything about search in MongoDB and instructs, "Use this skill for ANY question about MongoDB search", including open-ended ones. A question about full-text search with Atlas Search therefore goes to this skill just as a question about Vector Search or Hybrid Search does.